**Environment, extension and flag fields of `ClaudeAgentOptions` (Python Agent SDK)**

`ClaudeAgentOptions` in the Python Agent SDK has environment fields named `cwd`, `cli_path`, `settings`, `add_dirs`, `env`, `extra_args` and `setting_sources`. Its extension fields are `agents` (a dict of `AgentDefinition` values), `plugins`, and `skills`, which takes a list of strings or the literal `"all"`. Four boolean flags default to `False`: `include_partial_messages`, `include_hook_events`, `forward_subagent_text` and `verbatim_prompts`.

```python
agents: dict[str, AgentDefinition] | None = None
skills: list[str] | Literal["all"] | None = None
plugins: list[SdkPluginConfig] = field(default_factory=list)
```